A ticket-triage bot for a bike-rental service works in the staging AWS account. After deployment to the production account, it fails before any request reaches Claude, and the log shows `OutboundWebIdentityFederationDisabledException`.

The bot uses Workload Identity Federation (WIF), which authenticates an AWS workload to the Claude API by exchanging an AWS-signed OIDC token. It gets that token from the AWS STS `GetWebIdentityToken` API. Calls to that API fail with this exception when **Outbound web identity federation** is not enabled for the AWS account. The setting is an account-level flag that is off by default, so enabling it in staging does nothing for production.

The fix is made in the production account. Open **IAM** in the AWS console, select **Account settings**, and enable the flag, or run this Python one-liner with boto3:

```bash
python3 -c "import boto3; boto3.client('iam').enable_outbound_web_identity_federation()"
```